If the person who built an agent scenario (a breakout) for Anthropic's agent-sdk-workshop repository is unable to beat its starting config, workshop attendees won't manage it either. The author therefore plays the attendee: running every test prompt, confirming that the initial configuration works, and applying the README's own "what to tinker with" ideas. Revisions go on until moving from okay output to good output is clearly achievable. This check is the testing step for a new breakout, started with:

```bash
./workshop breakout my-agent
```